Working on a Base44 app without a local checkout, and without running deploy or push commands, is possible when development happens remotely inside Base44's cloud sandbox. The developer brings their own agent to do that work. In the Base44 plugin on the Claude plugin marketplace, the skill written for this approach is called `base44-sandbox`.